An organization with a third-party (3P) deployment that wants Auto mode to know what it trusts, and what to allow or block, gained a setting for that in Claude Desktop v6.28899.2 (2026-11-19). It covers Cowork and Code. Three cautions apply: blocking isn't guaranteed because a model interprets the rules, keeping the built-in rules requires `$defaults` as the first item of each list, and Auto mode stays off while the value is malformed. The key is `autoModeRules`.